**How does a Python sandbox container authenticate without a key in its code?**

In a self-hosted Claude Managed Agents (beta) setup where each session gets its own container, the spawn script forwards the session, work and environment IDs plus the per-session secret as `ANTHROPIC_*` variables. Since that secret, `ANTHROPIC_WORK_SECRET`, is what the worker relies on, the Python client is opened bare. The code reading those variables is `handle_item()` on `EnvironmentWorker`, imported from `anthropic.lib.environments` and scheduled as an asyncio task:

```python
async with AsyncAnthropic() as client:  # no credential: the work secret is used
    worker = EnvironmentWorker(client, workdir="/workspace")
    task = asyncio.create_task(worker.handle_item())
    await task
```